Checking from a shell who a member-owned Plugin is shared with in a Claude Enterprise organization takes one URL and two headers: `anthropic-version` set to `2026-10-21`, and `Authorization` with a Bearer key. An Admin API key with `read:org_audit` is one key that works.

```bash
curl https://api.anthropic.com/v1/organizations/plugins/$PLUGIN_ID/shares -H 'anthropic-version: 2026-10-21' -H "Authorization: Bearer $ANTHROPIC_API_KEY"
```

With the Plugin's ID in `$PLUGIN_ID`, this command calls the List Plugin Shares endpoint of the Claude Plugins API.